For collaborative research data management, the Claude marketplace carries a plugin built around the Synapse.org MCP server, where MCP means Model Context Protocol. That server comes from Sage Bionetworks, according to the marketplace listing. The plugin goes by the short name Synapse, and its page is claude.com/marketplace/plugins/synapse.